Ingrid supports a team of field geologists who keep survey files on their laptops. Her last internal tool failed on rollout because each person had to download packages and complete a sign-in flow first, and she doesn't want to repeat that with a tool that lets Claude search those files.

An MCP Bundle (`.mcpb`), the single-click package that installs a local MCP server in Claude Desktop, removes those steps. The bundle includes all of its dependencies, so the geologists have no packages to fetch. It works offline, since the server runs locally on each machine over stdio. It also requires no OAuth. Ingrid writes the file-search server, packs it with its `manifest.json` using `mcpb pack`, and hands out the resulting `.mcpb` file for each geologist to install.